Whether the model sees a given browser member in a Claude Messages API request depends on one value per member. When that value resolves to false, the member is withheld from the served schema of the browser toolset, the `tools` entry with type `browser_toolset_20260801`. Defaults are decided member by member, so no blanket default should be assumed. The setting is named `enabled`, accepts a boolean or null, is optional, and sits under the member's key in `configs`:

```json
{
  "type": "browser_toolset_20260801",
  "configs": {"type": {"enabled": false}}
}
```